**An open door in the starter code**

An engineering lead at a ticketing startup reviews a teammate's prototype. It grew out of the dice-rolling example in the "Build your first MCP server for Claude" quickstart, and the teammate wants to put it on a public address tonight and share the link with customers. The lead notices that nothing in it asks who is calling.

That observation is correct. The quickstart's MCP server, a program that gives Claude tools such as `roll_dice`, has no sign-in and lets anyone who can reach it call its tools. While it sat on `localhost` with Claude Code on the same machine, the teammate was using it alone. Hosted at a public HTTPS URL for claude.ai, the Claude desktop and mobile apps, or Cowork, it is open to whoever has the address. The team needs to add authentication for the connector before real users connect to it.